**Failed regenerations in the variant manifest**

The claude-for-manufacturing plugin, in the GitHub repository anthropics/claude-plugins-official, defines a handoff contract called the variant manifest. The `design-space-explore` skill emits it, with one row per design variant, and the `trade-study-report` skill consumes it to compare the options.

When a CAD model is rebuilt with parameter values near the ends of their ranges, geometry can self-intersect and features can fail to rebuild. The contract treats these regeneration failures as normal and not as a bug. They do not abort the batch. Each one becomes a row with `status: regeneration_failed` and a `status_detail` giving the reason.

A failed variant is never removed from the manifest. The contract's reasoning is that a dropped row cannot be told apart from a variant that nobody considered, so the trade study would describe a design space narrower than the one actually explored.

Staying in the manifest does not mean being ranked. For a row whose `status` is `regeneration_failed` or `skipped`, `trade-study-report` lists the variant as an unevaluated option, leaves it out of the ranking, and says that it was excluded.

The contract's sample manifest illustrates this with one failed variant and one skipped variant. Both remain as rows with `document_ref: null`, an empty `properties: {}` and a `status_detail` that explains what happened. Scoring them at zero is ruled out, because zero would put them first on any mass criterion where lower is better.